**Our organization has zero data retention for Claude Code. Can I still have Claude Code turn my session into a doc, and does that retention setting extend to Claude Docs?**

No on both counts. In organizations with zero data retention (ZDR) for Claude Code, Claude Docs isn't available in Claude Code, so asking it to turn a session into a spec or runbook as a doc won't work there. You can still use Claude Docs in chat and in Cowork. Be aware, though, that Claude Docs isn't covered by zero data retention when you use it in those places.